**When does the desk_agent eval call a car totaled, and what's the vehicle amount then?**

In step 9.5 of the fictional Acme Insurance manual in Anthropic's desk_agent eval, a vehicle is a total loss when the adjusted repair cost times 1.10 (the supplement reserve) is at or above the threshold percentage of ACV, the vehicle value that step computes. The threshold is 75%, or the manual's 3.5 figure for the state where the vehicle is garaged (the policy address) where that is higher. Rental and salvage handling stay out of the test. For a total loss, the vehicle amount is ACV plus sales tax on the ACV at the rate shown in the file plus the title fee. Otherwise it is the adjusted repair cost.